**Sorry if this is basic: the Claude federation rule wants some long number for my Google service account, but all I have is its email address. Where do I get the number?**

Ask gcloud for the account's unique ID, replacing the address with your own:

```bash
gcloud iam service-accounts describe inference-worker@my-project.iam.gserviceaccount.com --format='value(uniqueId)'
```

The output is a number such as `104892101234567890123`. It is the value Google puts in the `sub` claim of that account's identity tokens, and it belongs in `claims.sub` of your Anthropic Workload Identity Federation rule, the rule that lets the workload exchange its Google token for a Claude API access token.

Copy the whole number. Don't shorten it to a prefix, since `subject_prefix` should never be used for Google tokens.